**Q: What values does the `agent` parameter accept when creating a Claude Managed Agents session, and how do I choose among them?**

It accepts three forms, and all of them point at an agent that you created beforehand:

1. **A string ID.** The session runs on the agent's latest version at creation time.
2. **An object with `"type": "agent"`**, plus `id` and an integer `version`. The session is pinned to that version, which suits reproducible runs.
3. **An object with `"type": "agent_with_overrides"`.** Parts of the agent's configuration are replaced for that one session only.

In the Python SDK they look like this:

```python
latest = agent.id
pinned = {"type": "agent", "id": agent.id, "version": agent.version}
overridden = {"type": "agent_with_overrides", "id": agent.id, "model": "claude-opus-5-6"}

session = client.beta.sessions.create(agent=pinned, environment_id=environment_id)
```

Pick the string to follow updates, the pin to hold steady, and overrides for a one-off change.